**Q: Building a dashboard that mirrors our scheduled deployments in Claude Managed Agents. Which webhook types track the deployment itself?**

Six `data.type` values describe the deployment resource. You need `deployment.paused` for pauses, plus these five:

- `deployment.created`: a scheduled deployment was created.
- `deployment.updated`: its properties changed, for example an edited schedule.
- `deployment.unpaused`: it was unpaused, and the schedule resumes.
- `deployment.archived`: it was archived, either directly or as a result of agent archival or deletion.
- `deployment.deleted`: it was permanently deleted, with no object left to fetch.

The archived case surprises people, since archiving or deleting an agent can produce `deployment.archived` without anyone touching the deployment. Because events can arrive out of order, update the dashboard from the deployment you fetch, except for `deployment.deleted`, which you treat as final.